Why did yesterday's permission vanish? A data engineer had allowed an extra host for one agent session, started a fresh session this morning, and found the host blocked again. In the claude-quickstarts NVIDIA OpenShell demo, a change made with `openshell policy update` belongs to the single sandbox it names. It stays in place when that sandbox is stopped and started again, but no other sandbox inherits it. For every new session to get the rule, it has to go into `policy.yaml`, the file each new sandbox's policy is filled in from.

Timing matters too. A running sandbox picks up the update within about ten seconds. Adding `--wait` makes the command block until the change has loaded, but on a stopped sandbox `--wait` times out, so a script should use it only against a running one.